While hand-crafting test requests to a Model Context Protocol (MCP) server, a QA engineer named Ravi gets error `-32602` (Invalid params) every time. He has rechecked the tool arguments repeatedly and they look correct.

The gap may be in the request's `_meta` fields. In MCP protocol version `2026-07-28`, every request must carry `io.modelcontextprotocol/protocolVersion` and `io.modelcontextprotocol/clientCapabilities` in `_meta`. Clients should also include `io.modelcontextprotocol/clientInfo`, although it is not one of the two required fields. A request missing either required field is rejected with `-32602`. That same code is returned for many other malformed inputs, so the number alone does not identify the cause. Ravi inspects `_meta` on each request and confirms that both required fields are present.